**Sample postmortem prompt for Claude Cowork**

This sample prompt asks Claude Cowork to draft an incident postmortem from a named incident channel, using the team's template:

```
From #inc-2026-04-22-checkout-5xx, reconstruct the sequence of events with timestamps, write the customer impact summary, identify the root cause and contributing factors, and draft the postmortem in our template with owners on every action item. Be blameless: describe what the system did, not who made a mistake.
```

It works whether or not the Engineering plugin is installed.